`SKILL.md` is the standard entrypoint for an agent skill, according to the Team Chat preflight runbook in the partner-built Zoom plugin (anthropics/knowledge-work-plugins on GitHub). The same file also serves as a navigation convention for larger skill docs. The runbook describes its own status differently: it is a recommended operational convention, and a skill is not required to include it.